**`content` in a paused Resumable Messages response**

`content` is the response field that lists content blocks. With Resumable Messages, a beta feature of the Claude API, it holds only the complete blocks when the response stops at `max_tokens` or at the server timeout. A block that was cut off does not appear in it. If no block had completed by the time of the stop, `content` is empty.